Testers of Priya's Claude Code plugin for technical writers keep asking who made it, what it does and where the code lives. She has been answering by email and wants that information to travel with the plugin.

Filling in the user-visible metadata is one of the steps before a first release. Four fields in `plugin.json` carry it: `description`, `author`, `homepage` and `repository`. Alongside them she adds a `README.md`, placed at the plugin root.

One field has a format requirement: `homepage` must parse as a URL, so a note like "see our wiki" won't do and she needs a real address there. The manifest reference in the Claude Code docs says what each of the fields accepts.